# How an MCP Client Learns Which Registration Method Is Available

The Model Context Protocol (MCP) authorization specification, revision `2026-07-28`, gives a client several ways to obtain the OAuth client ID that it presents to an authorization server. The most common case is a client and server with no prior relationship, and it is served by Client ID Metadata Documents (CIMD). With CIMD, the client ID is an HTTPS URL that points to a JSON document describing the client.

An authorization server signals that it accepts such clients through one property in its OAuth Authorization Server metadata:

```json
{
  "client_id_metadata_document_supported": true
}
```

MCP clients SHOULD look for this capability. If it is unavailable, a client MAY turn to one of two alternatives.

The first is pre-registration, which relies on static client credentials, and MCP clients SHOULD support an option for them. This could be a client ID, plus client credentials where applicable, hardcoded for the MCP client to use with that particular authorization server. It could also be a UI in which users type these details after they have registered an OAuth client themselves, for example through a configuration interface that the server hosts.

The second is the OAuth 2.0 Dynamic Client Registration Protocol, RFC7591, through which an MCP client gets a client ID without user interaction. Both clients and authorization servers MAY support it. It is deprecated as of protocol version `2026-07-28` and is included for backwards compatibility with earlier versions of the MCP authorization spec.